A developer who updates a static bearer credential in a Claude API vault will not see the token in the reply. Vault credential responses leave out every sensitive field, so the stored token cannot be read back from them. What a sample reply does show is the credential kind, `"type": "static_bearer"`, and the MCP server address, `"mcp_server_url": "https://example-server.modelcontextprotocol.io/sse"`. Those two entries make up the whole `auth` object in that 200 response from Update a Credential, the beta endpoint `POST /v1/vaults/{vault_id}/credentials/{credential_id}` used with `anthropic-beta: managed-agents-2026-04-01`.